**An old script of mine runs `claude --remote "Fix the login bug"`. I assumed `--remote` was the current way to do this, and maybe a short form of `--remote-control`. Which is it?**

Neither. In Claude Code, `--remote` is a deprecated alias for `--cloud`, and that aliasing covers the existing-session form of `--cloud` as well. Since `--remote` is the deprecated name, switch your script to `--cloud`.

It isn't shorthand for `--remote-control`. That is a separate flag, shortened as `--rc`, which starts an interactive session you can also control from claude.ai or the Claude app.